Progress updates are the notes Claude writes between tool calls, delivered on the Claude API as `thinking` blocks. Claude Sonnet 5.6 hides the longer ones by default: any update beyond a sentence or two is returned as an empty `thinking` block. To receive the text of those updates, set the thinking display value so that it shows them. This is a change to plan for when moving to Claude Sonnet 5.6.